The working folder for a pipeline review in Claude Cowork is a single folder on the user's machine that holds the files the review needs: this week's pipeline export, last week's review doc and the stage definitions. The user drags those files in and points Cowork at the folder. Cowork reads its inputs from there and writes the scored sheet and the review doc back to the same place.